**Can I rename a Claude API key from a script?**

*Our keys have unhelpful labels and I'd love to tidy them up in Python, maybe switch off a stale one while I'm there.*

Both jobs belong to one Admin API method, `api_keys.update`, which takes the key's `apikey_...` ID as its first argument:

```python
client.beta.organization.api_keys.update("apikey_...", status="inactive", name="New Key Name")
```

That line makes two changes. `name` gives the key its new label, and `status="inactive"` deactivates it. Read the call carefully before looping it over your keys, because copying it as written would deactivate each one as well as rename it. The method is in SDK releases from August 26, 2026 on, under `client.beta.organization`.